An aquarium-care app built on `claude-fable-5-2` wants a second model to step in whenever a question is declined. Its developer is still undecided between naming the backup himself and using the shorter default setting, and he wants one beta constant that survives either decision.

The Claude API's server-side `fallbacks` parameter, a beta, re-runs a request on a fallback model inside the same call after a policy decline. It has an array form and a scalar form, `fallbacks: "default"`. The beta value `server-side-fallback-2026-07-01` supports both, so it is the constant to pick. With the array form in the Python SDK:

```python
response = client.beta.messages.create(
    model="claude-fable-5-2",
    max_tokens=16000,
    betas=["server-side-fallback-2026-07-01"],
    fallbacks=[{"model": "claude-opus-4-8"}],
    messages=[{"role": "user", "content": "How do I dechlorinate tap water?"}],
)
```

Moving to `fallbacks: "default"` later needs no change to `betas`. The parameter is rejected by the Batches API and unavailable on Amazon Bedrock, Vertex AI and Microsoft Foundry.